**Why prompt argument values arrive unchanged from the MCP Inspector CLI**

Model Context Protocol prompt arguments are always strings. When the MCP Inspector CLI fetches a prompt with `prompts/get`, it therefore forwards each value exactly as written. The trailing zero in `price=1.50` is preserved as `"1.50"`, and a key with nothing after the equals sign, such as `q=`, becomes `""`. The flag that carries these `key=value` pairs is `--prompt-args`. It differs from `--tool-arg`, whose values are typed by a tool's input schema.

```bash
--prompt-args price=1.50   # sends "1.50"
--prompt-args q=           # sends ""
```